A high-quality experience comes from specialization, in the view of Aaron Dignan, VP of Product & AI at Rocket Money. From that premise he drew a conclusion about product scope: the company's agent will keep thinking about money and only money. The agent he meant is Rowan, Rocket Money's Claude-based personal finance agent, which users contact by text message.